`egress.clusterCIDRs` is a value of the sandboxes Helm chart for self-hosted Claude Managed Agents on Kubernetes, and it lists cluster addresses to block for sandboxes. It matters when sandboxes may reach the public internet, because the cluster's API endpoint usually has a public address and would be reachable too. On Google Kubernetes Engine, print the endpoint's address with this command, substituting your cluster's name, and add it to the list:

```bash
gcloud container clusters describe my-cluster --format 'value(endpoint)'
```